A freight-audit firm's developer creates an agent with built-in tools, a set of external tools and a memory store, and leaves every approval setting blank. She assumes that one rule now covers them all.

In Claude Managed Agents on Amazon Bedrock (beta), the fallback permission policy is chosen per toolset, and it applies only when the toolset's `default_config` field sets no policy. The agent toolset (the built-in tools) and MCP toolsets get `auto`, under which a call can run unapproved, wait for approval or be denied. Where `auto` isn't available, they get `always_ask`, so each call waits. The memory toolset gets `always_allow`, which lets the agent write and delete memories with nobody approving. To replace a fallback, she sets `default_config.permission_policy` on that toolset, for example to `{"type": "always_ask"}`.